# Review checklist for Claude for government organization owners

Use this checklist for a periodic look at the **Billing** page in the organization admin portal. The first two items sit under the balance of the billing account, the funding pool your organization spends from, so they apply where the page shows that balance.

**Check what expires soon.** When credits expire within 30 days, **Expiring next** names the amount that expires next and the last day you can use it, as in "$5,000.00 expires on Mar 31, 2027". The date is in UTC, which matters if your team works in another time zone.

**Check what has left the balance.** **Used and expired** reports two amounts since credit was last added: what was used and what expired unspent. A line such as "$20,000.00 used (5%) · $280,000.00 expired" shows far more expiring than being spent. The two amounts plus the balance equal the total beside it. Both go back to zero the next time credit is added, so record them if you want to compare periods.

**Separate your usage from the pool's.** Every organization that the account funds shares the balance. To learn what your own organization used, open the **Analytics** page.

**Confirm your spend caps.** The page lists the caps currently set on your organization. Your tenant administrator sets them, and they cannot be edited on the Billing page. A cap of $0 means that your organization's spending from the account is paused.